**What exactly is Claude Duet? Is it just another chatbot?**

Claude Duet, currently a research preview, is a proactive agent, meaning it doesn't have to wait to be asked before doing something. You message it the way you'd message a trusted coworker, either by typing or by voice, and the conversation lives in one ongoing thread. A quick reply and a weeklong project both start in that same place.

The range of work it accepts is wide. You can send a quick request, such as scheduling a meeting. You can hand over a bigger task, such as the research for a decision you need to make. You can also give Claude Duet ongoing work, which it keeps moving while you're away.